Customer-owned storage means using your own bucket with Enterprise Frontier Safeguards (EFS, in beta) on Claude Platform on AWS. The choice is partly reversible. You can change the bucket or stop using it, but stopping takes the workspace off EFS. It can also permanently turn on Access Transparency, the record of Anthropic personnel access to covered data. Plan to use the bucket with one Anthropic organization only.